**Validate tool calls** and **Check files** behave differently under shadow mode, the Claude Enterprise Inference hooks state where the AI security server returns verdicts and a deny blocks nothing. With **Validate tool calls** on, the server receives tool call frames as well, and no tool call gets blocked. With **Check files** on (file checks are in beta), a few uploads are refused even in shadow mode. One example is when Anthropic can't read the organization's settings.